Context, as Anthropic defines it for Claude Cowork, is the information Claude works from. It has three sources in that product: the user's prompt, whatever files and folders the user has shared, and any tools the user has connected. Anthropic names Asana, Hubspot, Jira and Slack as examples of connected tools and notes that there are others.